Floot's tool list goes beyond file, database and publishing tools. It also includes `fetch`, `generate_image`, `get_current_context`, `get_guide` and `get_guides`. The last two are separate entries, one with a singular name and one with a plural name. Floot is a plugin in the Claude marketplace for building and hosting websites and mobile apps with the user's own Claude subscription.